**Changing download limits without restarting Claude Desktop**

An administrator who tightens downloads from `all` to `limited` doesn't need to ask users to restart Claude Desktop. A new value that arrives from a device management profile or policy, from the Enterprise Admin Console, or from a bootstrap server applies with no relaunch. This behavior belongs to `remoteFileDownloads`, the key for file downloads from SSH hosts and WSL Code sessions, which Claude Desktop reads from version 5.1231.0 on.